**I deleted my Claude Code runner pods before applying the egress rule and they came right back. How should I stop them?**

Kubernetes replaces deleted pods that belong to a Deployment, so scale the Deployment of runners to 0 replicas instead. For Claude Code self-hosted runners on VMs, run this on each VM with your unit's name:

```bash
sudo systemctl disable --now <runner-unit>
```

Runners that your `spawn-runner` hook started, such as Jobs, need stopping as well. This is the second step in switching runners to the egress rule for the self-hosted Agent Proxy (public beta): the orchestrator is stopped before it, so no new runners appear, and the rule is applied after it. Stopping runners interrupts their sessions.